**Q: If the Claude Tag sandbox has no AWS keys, how can Claude run the AWS CLI? The CLI signs its own requests.**

It still signs them, just with placeholder values. With an **AWS SigV4** custom connector in Claude Tag, the sandbox holds no real AWS credentials, so the AWS CLI or an AWS SDK produces a signature from placeholders. Agent Proxy, which sits at the boundary for outbound requests, strips that signature off and signs the request again using the credential stored in the connector. Only then does the request leave for AWS.

Claude therefore has three ways to call the endpoint: `curl`, an AWS SDK, or the AWS CLI.